**`background_tasks_changed` ordering**

`background_tasks_changed` is one of the messages that a host receives about background tasks in the TypeScript Claude Agent SDK. Version 0.3.292 changed its timing for a background task that is finishing. In that case it was made to arrive after two other messages for the same task, `task_updated` and `task_notification`. The ordering change was specific to finishing tasks.